`stop_reason: "pause_turn"` on the Claude API, returned when the server-side tool loop is paused mid-turn, calls for four steps:

1. Append the paused response, unchanged, as an `assistant` message.
2. Define the same tools as before.
3. If the response includes a `container`, as it does with the code execution tool, return its ID.
4. Inspect `stop_reason` on the new response, because it can pause again, and cap the number of continuations.

Requests that enable Resumable Messages (beta) continue with a resumption token.